Priya leads a team that maintains a logistics backend. In one afternoon she wants to know where shipping rates are calculated, get a rounding bug fixed and restructure an overgrown module. She wonders whether she has to script a different procedure for each job.

With Claude Code, she states each request and the agentic loop adapts to it. The loop is the cycle of gathering context, taking action and verifying results. Her question about shipping rates might need only context gathering. The rounding bug is a bug fix, which cycles through all three phases repeatedly. The restructuring is a refactor and might involve extensive verification.

In Claude Code, Claude decides what each step requires from what it learned in the previous step. It chains dozens of actions together and corrects course along the way.